Webhooks belong to Claude Managed Agents (beta) as a sub-feature. They send a small event, carrying a `type` and an `id`, to a registered endpoint when a major state change occurs. Their HIPAA status is inherited from the parent product, and that status is not eligible. The exclusion is stated for all Managed Agents sub-features, so webhooks have no separate HIPAA rating that differs from the rest of Managed Agents.